**Unexpected model after `model=` in the classifier log**

You started Claude Code with `claude --permission-mode auto --debug-file classifier-debug.log`, gave the auto mode classifier a command to review, and found that `classifier_request_started` lists a model other than the one you set through `CLAUDE_CODE_AUTO_MODE_MODEL`, a variable supported from v2.1.302. The same log explains why and names any step you should take. Find that explanation by searching for `ignoring CLAUDE_CODE_AUTO_MODE_MODEL`.